**Some of my users don't have git installed. Can they still add my Claude Code plugin catalog if I serve it from a web server?**

Yes, as far as the catalog goes. A plugin marketplace can be served as a hosted `marketplace.json` file, and users add it by giving its URL in a Claude Code session:

```
/plugin marketplace add https://plugins.example.com/marketplace.json
```

What they need is HTTPS access to that URL. They don't need `git` for the catalog itself. Note the wording: the exemption covers fetching `marketplace.json`. Claude Code downloads only that one file, so each plugin entry in it needs a source that can be fetched on its own, such as a `github` repository or an `archive` URL.